When engineers working in an Unreal simulation app need to talk in a live Zoom meeting, they can join from that app, with shared scene context going along with the discussion. Low-code UI interactions in this setup are driven by the Blueprint layer. The Zoom plugin for Claude, a partner-built plugin in the anthropics/knowledge-work-plugins GitHub repository, calls this case industrial remote collaboration in its Unreal Meeting SDK skill.